**Q: I put `{"type": "self"}` in a list on my Claude Managed Agents agent, but reading the agent back shows an ID and version there. Did something get rewritten by mistake?**

That is expected. A `self` entry reads back as the agent's own `id` and `version`. It is how an agent lists itself, and it works in both `subagents.predefined_agents` and `workflows.predefined_agents`:

```json
{
  "multiagent": {
    "type": "multiagent_20261001",
    "workflows": {
      "type": "enabled",
      "predefined_agents": [{ "type": "self" }]
    }
  }
}
```

The allowance covers the agent's own lists only. An agent that has `multiagent` set can't be listed by a different agent, neither as its subagent nor among its workflow agents. Managed Agents is in beta (`managed-agents-2026-04-01`), and the `multiagent_20261001` type isn't available on Amazon Bedrock.